# Troubleshooting: Cowork won't start in Claude Desktop for Windows

**Symptom.** Claude installed successfully, but Cowork fails to start with a virtualization error or a message like "Missing HCS services: HNS, vmcompute, vfpext."

**Cause.** The service stack belonging to Virtual Machine Platform, the Windows feature that Cowork requires, is not registered on the machine.

**Step 1: Rule out an unsupported host.** Cowork cannot run on virtual machines or VDI environments that lack nested virtualization. To learn exactly which check is failing, open Help > Troubleshooting > Show Logs in Claude Desktop and read `supported-features-info.json`.

**Step 2: Inspect the feature and its services.**

```powershell
Get-WindowsOptionalFeature -Online -FeatureName VirtualMachinePlatform
Get-Service vmcompute, hns
```

**Step 3: Re-enable the feature** if it shows as disabled or the services are absent.

```powershell
Enable-WindowsOptionalFeature -Online -FeatureName VirtualMachinePlatform -All
```

**Step 4: Use Restart.** Shutting down and powering on again is not a substitute. When Windows Fast Startup is enabled, a shutdown cycle can leave the virtualization services uninitialized.

**Step 5: Check the hypervisor if VMware or VirtualBox is also installed.** The Windows hypervisor must be set to launch at boot. From an elevated prompt, run `bcdedit` and find `hypervisorlaunchtype`, which should read Auto. If it shows anything else, set it and restart the machine:

```
bcdedit /set hypervisorlaunchtype auto
```